After a full afternoon of work on an API client, Fatima's Claude Code conversation is packed with pasted logs and abandoned ideas. She wants to shed that weight, yet she needs the decisions about error handling to survive, and she doesn't want to start over.

Two commands manage the context window from inside the session. First, `/context` shows what is taking up context right now, so Fatima can see where the space went. Then `/compact [instructions]` swaps the conversation history for a summary. The instructions are optional, and they tell Claude Code what the summary should concentrate on:

```text
/context
/compact focus on the error-handling decisions
```

Running plain `/compact` summarizes without a stated focus. By contrast, `/clear` starts fresh with an empty context, which is more than Fatima wants here.